Interlibrary loan requests can take a long time, so a library chatbot forwards each outcome to Claude whenever it lands. One outcome was refused with ``unexpected `tool_use_id` found in `tool_result` blocks``, and the developer's search of `messages` found no `tool_use` block with a matching `id`.

For async tools in the Claude Messages API, an empty search has three explanations:

- **Wrong `tool_use_id`:** correct the value.
- **A message thread contains the call:** in the continue request's first message, put the late result (a result that follows the call's first one) before any text.
- **The messages with the call are gone:** this happens, for example, after trimming history. Put them back from your own copy, including the call and its results. With no copy, drop every result of that call.

Claude doesn't receive dropped output, but a later tool call can return it.